What name does Claude Platform know an uploaded Skill file by? It uses the one attached in the request: SDK calls pass it as a file name argument, and cURL adds it through a `;filename=` suffix. The content itself can travel in either of two ways when you create a custom Agent Skill. You can send the files one by one as file objects, or pack the folder into a single zip archive:

```bash
zip -r financial_skill.zip financial_skill/
```